An analytics dashboard team has set up several trust rules for the same cluster. A developer adds a new one for the report generator and assumes Anthropic will look through them all and choose whichever fits the incoming token. The generator keeps being checked against the old one.

Workload Identity Federation does no implicit rule search. A federation rule (`fdrl_...`) maps a JWT from a registered identity provider to a service account, and Anthropic evaluates rules by ID. The client states which rule to use in the exchange request, the call that trades the JWT for a Claude API access token. Anthropic then verifies that the JWT satisfies that particular rule's match criteria. Another rule that happens to match plays no part. The developer needs to configure the report generator to specify the new rule's `fdrl_...` ID.